# The Unity wrapper and scene state in Zoom Video SDK apps

The Zoom plugin is a Claude plugin for planning, building and debugging Zoom integrations. It sits under `partner-built/zoom-plugin` in Anthropic's `knowledge-work-plugins` repository on GitHub. Its Video SDK skill contains a short troubleshooting guide titled "Unity Common Issues", which sorts problems into four areas: APIs that are missing compared with the native docs, join and session event issues, platform build permission problems, and rendering or state mismatch. Two of these areas concern a gap between what the SDK offers or reports and what the Unity project actually has.

## An API appears in the native docs but not in Unity

A Unity project reaches the Video SDK through a wrapper, and the wrapper has its own reference, separate from the native SDK documentation. Finding an API in the native docs is therefore not enough. The guide tells the developer to confirm that the API also exists in the Unity wrapper reference. Where the wrapper does not support a feature, the developer should implement fallback logic, meaning code that handles the case in which the feature is unavailable.

## The scene disagrees with the session

A rendering or state mismatch is a case in which the Unity scene no longer matches what the SDK reports. The guide gives two measures. The first is to keep scene state synchronized from SDK events, so that the events drive what the scene holds. The second applies to leave and rejoin transitions: participant objects should be reset at those points.